A subtitling tool fills in the headers of its Claude instruction bundles from a template, and the template wraps key terms in markup such as `<lang>Spanish</lang>`. For some languages it leaves the summary blank. Both habits break the rules for custom Agent Skills on the Claude API.

A custom Skill is an uploaded directory whose `SKILL.md` file has YAML frontmatter with two fields, `name` and `description`. XML tags are forbidden in both of them. The `description` has two more conditions: it can't be empty, and it can't exceed 1,024 characters. The template should emit plain text, supply a summary for every language and check the length before upload:

```yaml
---
name: spanish-subtitles
description: Line-length and timing rules for Spanish subtitles.
---
```

The `name` field has further limits of its own: 64 characters at most, only lowercase letters, numbers and hyphens, and no `anthropic` or `claude`.